**Checklist: periodic review of a Claude Models on Google Cloud (Anthropic managed) deployment**

Teams that call the Anthropic-run Claude API through a Google Cloud project can use this list for a recurring review. It covers models, permissions, logs, and the subscription.

**Models**

- Collect every Claude model ID that appears in your code and configuration.
- Compare them with https://platform.claude.com/docs/en/about-claude/model-deprecations, where Anthropic publishes all API deprecations and the replacements it recommends.
- Repeat this check at every review. No older model stays available indefinitely, because Anthropic regularly retires earlier models when safer, more capable ones launch.

**Permissions and audit logs**

- List the identities that hold roles such as `roles/claude.user` on the project.
- Look up what you find in the IAM permissions reference, a single page that documents permissions, roles, and audit log types for this offering: https://platform.claude.com/docs/en/api/claude-models-on-google-cloud-anthropic-managed-iam-permissions.
- If you want a record of requests, confirm that Data Access logs are turned on for `claude.googleapis.com`, with all Data Access log types selected. They are off by default. Admin Activity logs are always on.

**Subscription and billing**

- Open Google Cloud Marketplace at https://console.cloud.google.com/marketplace, which is where you manage the subscription and its billing.
- Write down any billing questions that come up and send them to Google Cloud Support, which is responsible for billing on Claude Models on Google Cloud (Anthropic managed).

**Follow-up**

- Assign an owner to each deprecated model found, and record the recommended replacement next to it.